**Q: Building dashboards for a Claude Platform MCP tunnel. What deserves an alert, and which logs will I want if something goes wrong?**

Logs serve two purposes for MCP tunnels, a research preview feature of Claude Platform.

Day to day, monitor the tunnel stack and alert on three kinds of signal: warnings, errors, and unusual traffic patterns. Warnings are included, so an errors-only alert rule falls short.

Following a suspected breach of the tunnel token, TLS keys or proxy host, you will inspect three sets of logs:

- the proxy's logs
- cloudflared's logs
- the MCP servers' logs

Focus on the window in which the compromise is suspected to have happened. That review is the last of the six breach-response steps, and it takes place before the newly provisioned tunnel is brought online.